**Question:** If Claude reasoned on step one of my agent run, can I assume it stays in "thinking mode" for the remaining tool calls?

**Answer:** No, that assumption will break your code. Adaptive thinking on the Claude API starts over with every request, so an earlier step doesn't lock in the behavior of a later one. In a tool loop, Claude might think before its first call, after any tool result, or at no point in the run.

This reset is why adaptive thinking fits agents: picking a search query may need little reasoning, while reconciling conflicting results may need a lot. Write your response handling so that it accepts both shapes, with thinking blocks and without them, on every iteration.